**Annotated code: deciding whether a failed Claude Messages API call should be retried**

This Python helper takes the HTTP status, headers, and parsed JSON body of a failed response and picks an action.

```python
SPEND_PREFIXES = (
    "You have reached your specified API usage limits",
    "You have reached your specified workspace API usage limits",
)

def next_action(status, headers, body):
    error = body["error"]
    if (status == 400
            and error["type"] == "invalid_request_error"
            and error["message"].startswith(SPEND_PREFIXES)):
        return ("alert_admin", error["message"])
    if status == 429 and "retry-after" in headers:
        return ("wait_seconds", headers["retry-after"])
    return ("surface_error", error["message"])
```

*First branch.* A spend limit that the organization set for itself produces a 400 `invalid_request_error`. The first prefix matches an organization limit and the second a workspace limit. The helper forwards the message because it states when access resumes, and an administrator can restore access sooner by raising or removing the limit.

*Second branch.* Messages API rate limits are measured per model class in requests per minute (RPM), input tokens per minute (ITPM), and output tokens per minute (OTPM). Going over any one of the three yields a 429 that describes which limit was exceeded. If `retry-after` is present, the caller waits that many seconds.

*What else a 429 can mean.* A sharp rise in usage can trigger a ramp limit, which caps how fast token usage on a model grows. Every model has its own ramp limit, so a service that shifts heavy traffic to another model should do so gradually. Claude Code is another case: its workspace's limits are checked separately, and requests over that limit can receive a 429 carrying `retry-after` in place of the 400.